Claude Opus 5.6 belongs at the top of the shortlist for a developer building a customer service agent on the Claude API. Model selection for support chat is a trade-off among three factors: what the agent costs, how accurate its answers are, and how long customers wait for a response. Claude Opus 5.6 is the suggested first choice because it balances all three. It is a starting point, so a team that later needs faster replies can lower the effort level.